**Managing time entries with the PointOne connector**

PointOne's connector for Claude lets users change their timekeeping records as well as read them. Users can create, update, and archive their own time entries, and they can start and stop timers. They can also submit eligible entries for billing after confirmation. PointOne is a timekeeping and billing-compliance platform for law firms, and these actions are bounded by the user's permissions, firm settings, ownership restrictions, and ethical walls.